**What stays blocked until we accept the EFS terms?**

*The terms for Enterprise Frontier Safeguards (EFS) are still waiting for sign-off here. Can I get started on the eligibility list and the Claude Console in the meantime?*

Two things depend on acceptance. The eligibility list download needs the accepted EFS terms as well as approval for your organization to offer EFS, so check both if the newest version returns a 404 error or an empty `data` list. The **EFS eligible** control in the Claude Console is also tied to the accepted terms, and it needs you to have the Organization Admin role.

Once the terms are accepted and you hold that role, a missing **EFS eligible** control is a question for your Anthropic account team.